**Q: We offer EFS to our customers, but a new one doesn't qualify. Where should their traffic go?**

Set up a separate workspace before you serve them. For a customer who isn't eligible for Enterprise Frontier Safeguards (EFS), a company offering EFS on Claude Platform creates a workspace with EFS off and Human Review on. Human Review is an Anthropic team's review of what safety monitoring finds. Storage needs attention in that workspace: models that require 30-day data retention need the **Anthropic managed** card, which is the Claude Console's option for storage run by Anthropic. This setup step is optional, and it matters once you take on a customer without EFS eligibility.